An operations lead at a Medicaid managed care organization is looking through open-source healthcare tools and wonders whether one that reviews approval requests was written for hospitals submitting them or for insurers deciding them.

The `prior-auth-review-skill` in Anthropic's anthropics/healthcare repository is built for the deciding side. Its stated target users are health insurance payer organizations, and it names three kinds: Medicare Advantage, Commercial and Medicaid MCOs. Her organization falls in the third group.

The design follows from that audience. The skill takes incoming prior authorization (PA) requests from healthcare providers, checks medical necessity against coverage policies and produces a proposed decision for a payer professional to review and sign off. According to its README, the output is a draft, and the payer keeps full responsibility for the final decision.